**Auto mode on Claude Enterprise**

Claude Enterprise is one of the offerings where Claude Code's auto mode stays opt-in, according to Anthropic's changelog. This differs from Pro, Max, and Team plans, where new sessions run in auto mode starting August 14. Enterprise admins still have a way to change the starting mode: they can make auto mode the default through managed settings.